**`/reload-plugins` after a path fix**

`/reload-plugins` is the Claude Code command to run once you have repaired a plugin path that produced a `path couldn't be checked` error. It loads the plugin or component that Claude Code had left out because the operating system returned an error for that path. Restarting Claude Code is the alternative way to load it.

```text
/reload-plugins
```